**Q: An old tutorial I'm following uses `claude-3-haiku-20240307`. Can I copy that ID, or maybe use Claude Sonnet 3.7 instead?**

Neither is available on the Claude API anymore. Four Claude 3-series models were retired during 2026, and both of your candidates are among them:

- Claude Opus 3 (`claude-3-opus-20240229`): Jan 5, 2026
- Claude Sonnet 3.7 (`claude-3-7-sonnet-20250219`): Feb 19, 2026
- Claude Haiku 3.5 (`claude-3-5-haiku-20241022`): Feb 19, 2026
- Claude Haiku 3 (`claude-3-haiku-20240307`): Apr 20, 2026

Claude Platform on AWS, Claude Models on Google Cloud (Anthropic managed) and Microsoft Foundry share these dates, while Amazon Bedrock and Claude Models on Google Cloud (Google managed) set their own. The current Haiku is Claude Haiku 5.5.